The **Cloud sessions**, **Remote Control**, and **Scheduled tasks** toggles all need a check after a Claude Enterprise organization applies the unified HIPAA configuration, the setting for organizations that handle PHI under a BAA with Anthropic. Applying it can turn these Claude Code cloud features off, but any that were already on and available to members can stay on. **Cloud sessions** and **Remote Control** are at **Organization settings > Claude Code**, and **Scheduled tasks** is at **Organization settings > Capabilities > Automation**. Turn off any that the organization's policies don't allow.